Maren builds a customer chat widget in TypeScript. She has been hand-writing HTTP requests to Claude and wants to replace them with typed calls, one for a nightly job that needs a single finished reply and one for the live chat, where she wants a stream.

The Anthropic TypeScript SDK covers both on `client.messages`, where `client` is the SDK's client object. For the nightly job, `create` takes an object of request parameters, sends POST /v1/messages and returns a `Message`. For the chat, `stream` returns a `MessageStream` instead. Its signature also differs: a request body comes first, followed by an optional options argument.

```ts
client.messages.create({ ...params })   // -> Message, POST /v1/messages
client.messages.stream(body, options)   // -> MessageStream; options may be omitted
```

Maren's choice follows the type that she wants back: `Message` from `create`, `MessageStream` from `stream`.